**Credentials and endpoints in the Anthropic C# SDK**

Three properties on `AnthropicClient`, the client class of the Anthropic C# SDK, determine which credential a request carries and where the request goes. Each is paired with an environment variable.

| Property | Environment variable | Default |
| --- | --- | --- |
| `ApiKey` | `ANTHROPIC_API_KEY` | None |
| `AuthToken` | `ANTHROPIC_AUTH_TOKEN` | None |
| `BaseUrl` | `ANTHROPIC_BASE_URL` | `"https://api.anthropic.com"` |

A client built with no initializer takes its configuration from those variables. Assigning properties configures it by hand, and the two approaches can be combined.

```csharp
using Anthropic;

AnthropicClient fromEnvironment = new();
AnthropicClient byHand = new() { ApiKey = "my-anthropic-api-key" };
```

The two credential properties accept different things. `ApiKey` holds a Developer API key. `AuthToken` holds an access token, for example one issued by Workload Identity Federation.

Having no default does not make either property mandatory. The client is able to locate a credential from a CLI sign-in or from Workload Identity Federation, so a program may leave both unset. The requirement is that some credential exists: the Claude API answers a request that has none with a 401 error.

One kind of key needs an extra piece of information. If the API key is a personal or service account key scoped to the organization, the request must name a workspace by carrying the workspace ID in the `anthropic-workspace-id` header. The C# SDK provides a per-request option for selecting the workspace.